**Our translators are picky about terminology, and we have product words that need to come out the same way every time. If I hook General Translation up to Claude, is there some way for Claude to help steer how things get translated?**

There is. The General Translation connector lets Claude build and edit what the platform calls context, meaning the material that guides translations. That context consists of glossaries, term translations and custom instructions. For your product vocabulary, glossaries and term translations are the relevant pieces. The related tools include `create_context_group`, `assign_context_group`, `generate_project_context`, `import_context_content` and `export_context_content`. Claude reaches all of these from within a conversation about your General Translation projects.